**What's the safe way to pull the answer out of a Claude response in Python when reasoning is enabled?**

Check each block's `type` and never index by position. A Messages API response can place `thinking` blocks ahead of `text` blocks. With adaptive thinking, though, a model such as Claude Opus 5.6 can skip thinking on a request that doesn't need it, and then no `thinking` block appears. The answer's index shifts between calls as a result.

With the Python SDK, given `response` from `client.messages.create`:

```python
for block in response.content:
    match block.type:
        case "thinking":
            print("Summary:", block.thinking)
        case "text":
            print("Answer:", block.text)
```

This loop handles responses with and without thinking blocks.